A developer at a retail startup wants Claude to look at a repository and a shared spreadsheet folder from Slack. He messages the Slack admin, reasoning that whoever approved the app can also hand it the company's logins.

The Slack admin is the wrong person to ask. Installing the Claude app for Claude Tag grants no access to GitHub, Google Drive, a data warehouse or any other system. Credentials for those are provisioned separately by an Owner or a Claude Tag admin of the Claude organization, and they live on Anthropic's side rather than in Slack. The developer should take his request for GitHub and Google Drive access to one of those two roles. The Slack install covers what the app does inside the workspace, such as reading and posting in channels it belongs to.